By default, `memory_versions.list` returns metadata and leaves out the text of each snapshot. The call belongs to Claude Managed Agents memory stores (public beta), where a memory version is an immutable snapshot made whenever a stored text file changes. Results arrive paginated, ordered newest first. Each item includes `content` only when the request passes `view="full"`, as in this Python example:

```python
for v in client.beta.memory_stores.memory_versions.list(store.id, view="full"):
    print(v.id, v.content)
```